A sales enablement lead has a folder of call transcripts from the past quarter and wonders whether an AI model can take in that much at once, or only a few files.

Anthropic gave a sense of scale when it announced the Claude Enterprise plan on September 10, 2024. The plan's expanded context window is 500K, and Anthropic said this is equivalent to hundreds of sales transcripts, dozens of 100+ page documents, or medium-sized codebases. The context window is the material Claude works with during a collaboration. Size matters here because, according to Anthropic, ingesting knowledge enables Claude to provide deep, function-specific guidance. By Anthropic's comparison, a set of transcripts numbering in the hundreds is the kind of material the 500K window holds.